`event_start` and `event_delta`, the preview events of Claude Managed Agents (beta), differ from persisted events in two ways. They have no `id` and no `processed_at` of their own, and the sole identifier on them is the `id` of the event they preview. Their type strings also depart from the `{domain}.{action}` naming convention that persisted events such as `agent.message` follow.